The /plan-payroll workflow in the Claude for Small Business plugin handles overdue invoices after the cash forecast. Claude reads each one, ranks them, scores the customer on how they have paid before, and drafts a reminder calibrated to that history. A customer who pays on time gets a friendly note, and a repeat late payer gets a firmer one. The user reads every draft, changes what they want, approves, and tells Claude which reminders to send.